A bug in a fleet maintenance product tagged about thirty of its 500 queued inspection summaries as payable by a trucking customer. The on-call developer is drafting an apology with a refund offer and is about to rerun all 500.

Neither step is needed. The tag comes from Linked billing, a beta Claude Platform OAuth feature that bills an app's Claude API usage to a customer's Claude organization. Inside a message batch, a request marked for the customer is refused with an `errored` result and an `invalid_request_error`. Nobody is billed for it: not the trucking company and not the product's own organization. The batch's other requests run as usual. The developer resends only the thirty refused summaries, with `bill_to` set to `self` or with no `billing_policy`, and the product's organization pays for them.